**Routing a long-running tool around code execution**

Slow tools fit poorly with programmatic tool calling on the Claude Messages API: a call from Claude's code needs a final result within about 4 minutes and can't use async tools. A tool such as a lengthy build is better called by Claude directly, since a direct call can get a running result first and its real output later. There are two ways to arrange that in the tool's definition. Leave out the `allowed_callers` field entirely, or give it this JSON value:

```json
"allowed_callers": ["direct"]
```